**Glossary: two different meanings of "disabled" in self-hosted memory sync**

These terms describe `EnvironmentWorker`, the Python, TypeScript and Go SDK class that runs tools and syncs memory stores in Claude Managed Agents (beta) self-hosted sandboxes.

**Delete propagation.** The option that decides whether a file removed inside the sandbox is also removed from the memory store. Its name is `memory_sync_deletions` in Python, `memorySyncDeletions` in TypeScript and `MemorySyncDeletions` in Go. Its reach ends at deletes: new and changed files upload, and remote changes download, in the same way under every value.

**`"enabled"`.** The default value. A file's disappearance doesn't trigger an immediate delete. The worker removes it from the store after a later sync confirms that it is still gone. Go represents this as `environments.MemorySyncDeletionsEnabled`, the zero value, so omitting the field means that deletes propagate.

**`"log_only"`.** The worker performs the checks that `"enabled"` performs and then records the would-be deletes in its log without carrying them out. Use it to audit behavior before trusting `"enabled"`. The Go constant is `environments.MemorySyncDeletionsLogOnly`.

**`"disabled"` (deletes).** The worker never deletes from the store. Memory otherwise keeps working.

**Disabled memory support.** A separate and much broader state, reached through the sync interval option: `memory_sync_interval=None` in Python, `memorySyncIntervalMs: null` in TypeScript or a negative `MemorySyncInterval` in Go. Stores are neither downloaded nor synced. A session that has stores attached runs anyway, with a system prompt that still describes them. Reserve this state for workers whose sessions never attach stores.

An operator whose goal is that nothing in a sandbox removes files from a store wants `"disabled"` or `"log_only"` on delete propagation, with the interval left active.